**Q: I need a connect token for a second host, but our MCP tunnel's page in claude.ai has no "Connect tokens" section at all. Am I looking in the wrong place?**

A missing **Connect tokens** section is one sign that the tunnel is a research preview tunnel. The other signs on the tunnel's page are a **Beta** badge or **Beta token**, and any one of the three identifies it.

For a research preview tunnel, read the "Upgrading from research preview" guidance first, before you try to serve the tunnel from several clusters or hosts in Claude Enterprise. After that, the procedure for adding a Docker Compose host has you ask an Owner or Primary Owner for a connect token named for the new host.